A data analyst at a meal-kit company has test cases saved in a file and a function that sends each one to Claude. He has been reading the answers and scoring them in a notebook margin, which will not scale.

The `run_evaluation` method of the Python `PromptEvaluator` class, from Claude Academy's "Claude with Amazon Bedrock" course, compares a prompt's output against expected criteria:

```python
evaluator = PromptEvaluator(max_concurrent_tasks=3)

results = evaluator.run_evaluation(
    run_prompt_function=run_prompt,
    dataset_file="dataset.json",
    extra_criteria="""
    The output should include:
    - Daily caloric total
    - Macronutrient breakdown
    - Meals with exact foods, portions, and timing
    """
)
```

`run_prompt_function` takes his `run_prompt` function, which receives a test case's inputs and returns the model's response. `dataset_file` names the file of test cases, here `dataset.json`. `extra_criteria` holds added criteria that guide the grading. The run also generates an output.html report with results for each case.